Claude Slides is the kind of artifact Claude makes for decks, and it is separate from Claude Design, which produces prototypes on artboards. Asking for slides or a deck is how you get one. Claude can also take an existing design and turn it into a deck without leaving the conversation, which is the fix when you wanted a presentation and received artboards lacking a Present button.